Claude Code limits how many characters of skill metadata the Skill tool is shown. The limit is dynamic: it is sized at 1% of the context window, with 8,000 characters as the fallback. To replace that budget with your own value, use the environment variable `SLASH_COMMAND_TOOL_CHAR_BUDGET`. The word "skill" doesn't appear in the variable because the older name was retained so that backwards compatibility is preserved.